A local MCP server in Claude Desktop on 3P will not start when the script that provides its environment variables fails, and printing nothing at all is treated as failing. A script with no variables to hand over therefore has to output the empty JSON object `{}`. Failing on purpose is the recommended response to an empty value. These rules govern `envHelper`, a setting of `stdio` (local command) entries in the `managedMcpServers` key.

```sh
#!/bin/sh
token="$(cat /opt/acme/token)"
[ -n "$token" ] || exit 1
printf '{"TICKETS_TOKEN":"%s"}\n' "$token"
```